How do you know that sessions have finished once clients have stopped sending messages ahead of a self-hosted Claude Managed Agents upgrade? Ask your own server, from a second terminal that points to it, and keep asking until it shows no running session. A session that never finishes calls for interrupting the agent. The command that gives the answer is `ant beta:sessions list --status running`.